**Describing a post-closing action item**

A post-closing task can be one that legal owns or one it only supports, marked `legal-owns` or `legal-supports`. Its deadline rests on a purchase agreement obligation (`pa-obligation`), a `regulatory` basis or `best-practice`. The workstream is legal, hr, it, finance, real-estate or other, and priority runs from critical through high and medium to low. Progress is `not_started`, `in_progress`, `complete`, `blocked` or `deferred`, with `blocker` describing an obstacle and `depends_on` naming another item's id. Workplan items take this shape in `integration-management`, a skill in the corporate-legal plugin of Anthropic's claude-for-legal repository.